**I assumed I'd need someone to create a Claude Console account for me before I can log in to our Claude Platform on AWS organization. Who does that?**

Nobody has to. Claude Platform on AWS provisions your Claude Console user just-in-time, at your first sign-in. Access is federated through AWS IAM, so what you need is an IAM role that carries this permission:

```
aws-external-anthropic:AssumeConsole
```

Assume that role, open the **Claude Platform on AWS** service page in the AWS Console, select **Admin** or **Developer**, and click **Sign in**. The AWS Console issues a JWT and redirects you to `platform.claude.com`. If you lack such a role, ask whoever manages IAM in your AWS account.